**Q: When later turns skip directly to my fallback model, whose settings does it run with, and how do I spot this while streaming?**

That shortcut is called sticky routing. With the Claude API's server-side fallback beta, a conversation that a fallback model has answered can be sent straight to that model on later requests that set `fallbacks`. The settings that apply are the ones in that model's own entry in `fallbacks`.

For streams, the routing happens before the stream opens. The `message_start` event therefore already names the fallback model, for example `claude-opus-4-8` on a request for `claude-fable-5`. No `fallback` block appears, because the requested model never ran. A refusal before any output also puts the fallback model in `message_start`, but a `fallback` block follows in that case.